The OS identity broker handles sign-in for the local Microsoft 365 connector in Claude Desktop on 3P on Windows and macOS devices that are set up for it. Brokered sign-in presents a system account picker. Its tokens include the device identity claim, which device-based Conditional Access policies such as *Require compliant device* evaluate. If the broker is unavailable, the system browser opens for sign-in instead, and device-based policies block that path unless the browser itself provides the device identity.